The developer of a recipe-planning service on Claude Platform on AWS wants prompts and replies left unstored once each response comes back. She has been scanning her request code for something to switch on.

What she wants is zero data retention (ZDR), which prevents customer prompts and responses from being stored at rest after the API response is returned, except where needed to comply with law or combat misuse. On Claude Platform on AWS, ZDR is available on request. To enable it, she contacts her Anthropic account representative.

HIPAA readiness is offered on Claude Platform on AWS too, subject to that platform's requirements. It is a different arrangement, meant for organizations handling protected health information, in which data can be retained under safeguards. For the recipe service's goal of unstored prompts, ZDR is the arrangement to ask the representative about.